Closing opportunity gaps and making high-quality learning accessible to everyone are the roles that one education company envisions for AI, according to Anthropic's customer case study. The same company, which builds its AI tools with Claude, has the mission "to give every child on Earth an education they love." That company is ClassDojo.